A maintainer of the Model Context Protocol (MCP) project, Sofia, spent a week handling a protocol vulnerability with a few colleagues in a closed chat room. The incident is over, but the room was quiet and productive, and someone suggests keeping it for planning ordinary releases and refactors.

On the MCP Contributor Discord, a private channel is a temporary incident room, not a place for routine development. It was justified for the vulnerability, since security incidents are one of the few purposes for which private channels exist. The everyday work should go back to public channels, which are the default, such as an SDK's `#<lang>-sdk-dev` channel.

One kind of subject is treated differently. Matters concerning an individual contributor may remain private, so Sofia need not bring such a matter into a public channel.